`enabled` and `defer_loading` are the only fields allowed in a member's value inside `configs`, the object that adjusts member tools of the computer use and browser use client toolsets in the Claude Messages API. Keys are member names, as in `"javascript_exec": { "enabled": true }` for `browser_toolset_20260801`. An unknown member name is rejected, and so is any other field. A member keeps its defaults when you omit it, pass `{}` or restate a default.